Preparing a board deck in Google Slides, a nonprofit director asks Claude to pull text from another document in Drive and then save the deck as a PDF. Both requests fall outside what the sidebar can do.

Claude for Google Workspace (beta) is designed to see and work on only the file it is opened in, plus any connectors he turns on. Spreadsheets are the exception: if he or his admin grants the Sheets permission for native Google charts, Claude can create spreadsheets and read, change and delete any spreadsheet he can open, from Docs, Sheets, and Slides alike. It can't open, create, or copy other kinds of files in Drive, and it can't export the file as a PDF or download. He should paste the other document's text into the chat or attach it as a file, and export the PDF himself.